# Questions developers ask before building file transfers for a Claude connector

File transfers are an experimental feature that lets a tool on a remote MCP server take a file from Claude (an upload) or hand one back (a download).

**Can I keep the SDK version from the quickstart?**
The Claude connector quickstart uses the `@modelcontextprotocol/sdk` package, and version 1.32.2 of it handles neither uploads nor downloads. Choose a library version that supports MCP revision 2026-07-28.

**Do uploads need more from the library than downloads?**
Yes. To receive uploads, a tool must be able to return an `input_required` result containing your own `_meta`, so check that the library allows this.

**Do I replace the MCP revisions that I serve now?**
No. Add revision 2026-07-28 over Streamable HTTP and continue to serve the current ones.

**My files are in a bucket on a storage provider's domain. Can Anthropic approve that host?**
You can request it. Enter the exact host name of the bucket or account in the developer portal, and be ready for a reviewer to ask you to confirm that it belongs to you. When the portal refuses the host, serve the files from a host on a domain of your own.

**How do I get an account for testing?**
You need a Claude account that has access to file transfers. If yours lacks access, or you can't tell, write to `mcp-review@anthropic.com`, give the account's email address, and ask to turn on file transfers for testing. Team and Enterprise organizations also send their **Organization ID**, which is under **Organization settings > Organization and access**.

**Which files should I test with?**
Use made-up files, not real ones.